Priya is adding a panel to her company's Windows meeting client where people can ask an AI about the discussion. She has the helper object but cannot see how her code hears about answers or state changes.

The AI Companion example in the partner-built Zoom plugin (anthropics/knowledge-work-plugins) shows the pattern for the Zoom Meeting SDK for Windows. AI Query, the feature that gives AI-generated answers about meeting content, reports through callbacks declared on `IMeetingAICompanionQueryHelperEvent`. Priya subclasses that interface, overrides its callbacks, creates an instance and registers it on the `IMeetingAICompanionQueryHelper` with `SetEvent`.

```cpp
class AIQueryEventHandler : public IMeetingAICompanionQueryHelperEvent {
public:
    void onQueryStateNotSupported() override {
        // Meeting doesn't support AI query
    }
    // ... the remaining callbacks
};

AIQueryEventHandler queryHandler;
queryHelper->SetEvent(&queryHandler);
```

Here `queryHelper` is the pointer returned by `GetMeetingAICompanionQueryHelper()`.